**Why package installs and page fetches fail**

If package installs fail in a Cowork session and web fetch cannot load pages in Claude Desktop on Claude for Government, the egress allowlist may have no entries. On Claude Desktop before version 2.37337.0, two destinations remain reachable from those tools even then: the Claude for Government service address and, where an administrator configured a **Telemetry endpoint** on the Config page, the host of that telemetry collector. The setting to check is **Allowed network hosts**, since an empty or unset list produces these failures.